Ninety days after issuance was the expiry point for the $1,000 in usage credits that eligible new Claude Code and Claude Cowork users could receive on usage-based Claude Enterprise plans. The 90 days were counted from when the credits were issued. Normal billing applied to usage after the credits had been used up. Anthropic stated both rules on June 2, 2026, when it announced Claude Enterprise per-seat activation credits.